**How to make your first custom widget with Claude for Android**

Claude for Android can build a home screen widget from a description you give it in a chat. These custom widgets are in beta on the Pro, Max, and Ultra plans, and they run on Android phones and tablets. They are a different thing from the Claude widget that starts a new chat.

**1. Check the device.** You need Android 12 or later, the latest version of the Claude app, and Android System WebView 140 or later. The newest Opus or Sonnet model makes the best widgets.

**2. Ask for the widget.** In a chat, describe what you want, such as "Make me a home screen widget that tracks my water." An incognito chat can't make one. If you would rather begin from a template, look in Settings > Widgets in the Claude app.

**3. Place it from the chat.**

1. Find the widget's card in the chat and tap "Allow" if it asks.
2. Pick a size.
3. Tap "Add to home screen."
4. Confirm when the home screen asks.

You can also start from the home screen. Touch and hold it, tap "Widgets," find Claude, add Widget in the size you want, and choose yours from the list. Either way, the widget works in your default home app and isn't made for the lock screen.

**4. Adjust the fit.** Touch and hold the widget and drag its edges to resize it. Its text grows with your font size wherever there is room. If the words are still too small to read, ask Claude for larger text or use a larger size.